ZDR, short for zero data retention, is something Claude Managed Agents (beta) is not eligible for. A single exception exists: self-hosted Managed Agents under Legacy ZDR. Sessions, the running agent instances in this feature, are stateful resources, and their transcripts remain until you delete them.